The structured outputs note on citations with web search describes only models later than Claude 5.5. So does the order of properties given under "Property ordering" in the Claude API's general structured outputs schema rules. Claude Mythos Preview and models numbered 5.5 or lower aren't covered by either one. Those models write properties in the order that the schema lists them, required or optional, and can skip an optional property.